A senior banker who signs off on client decks has been caught before by a market size that differed between two slides. She asks what Claude inspects before handing her a file. Phase 4 of the pitch-deck skill in Anthropic's anthropics/financial-services repository gives Claude a validation checklist to apply to each slide image. It checks that:

- text is readable against the background;
- tables are actual objects, with no `|` or tab separators creating fake columns;
- charts and tables fill their designated areas;
- bullet formatting is consistent within sections;
- font sizes match across same-level boxes;
- no content goes beyond slide boundaries;
- no placeholder formatting is retained, meaning no large colored boxes with data dumped in;
- the same metrics and figures are identical across all slides where they appear.

The last item, which the skill calls cross-slide consistency, covers the mismatch that she ran into.